**Surely `not_ready` just means the database is down? That's what my self-hosted Claude Managed Agents Compose server is answering.**

It may have nothing to do with the database. The readiness answer contains individual checks, and the one whose state is `failed` tells you where the fault is. A failed `upstream` check means that the Claude API rejected your Claude API key, the `ANTHROPIC_API_KEY` value in `.env`. A failed `database` check has two possible meanings: the database refused the server's login, for instance because of a wrong password, or a connection that was already open broke. The server log tells those two apart:

```bash
docker compose logs -f cma-server
```

Should the log show neither, check that the server can reach the database.